**We use prompt caching with the Claude API and flip `tool_choice` from turn to turn. A teammate says that wipes the whole cache. True?**

Only part of it. `tool_choice` is the Messages API parameter that sets whether Claude may, must or can't call tools (`toolChoice` in Java and PHP, `ToolChoice` in C# and Go). When its value differs from one request to the next, the cached messages are invalidated. Your tool definitions and your system prompt remain cached.

Going from `{"type": "auto"}` to `{"type": "none"}` partway through a conversation, for example, costs you the cached messages but leaves the cached tools and system prompt in place. Holding `tool_choice` constant across requests avoids this particular invalidation.